**Q: Need prompt caching prices for Claude Opus 5.6, Sonnet 5.6 and Fable 5.2. Do the 5.5 versions differ?**

Claude Opus 5.5 matches Opus 5.6, and Claude Sonnet 5.5 matches Sonnet 5.6. These are the Claude API prices per million tokens:

| Model | Base input | 5-minute cache writes | 1-hour cache writes | Cache hits and refreshes | Output |
| --- | --- | --- | --- | --- | --- |
| Claude Opus 5.6, Opus 5.5 | $4 | $5 | $8 | $0.20 | $20 |
| Claude Sonnet 5.6, Sonnet 5.5 | $2 | $2.50 | $4 | $0.10 | $10 |
| Claude Fable 5.2 | $8 | $10 | $16 | $0.20 | $40 |

A write stores a prompt prefix for the stated lifetime, and a hit reuses it. Claude Fable 5.2 has twice the base input price of Opus 5.6, yet both charge $0.20 for hits.